A physics postdoc asks Claude Code to tidy a folder of simulation scripts. Partway through, Claude stops to ask whether the old output files should be kept. The postdoc worries that other steps lined up in the same reply will go ahead on a guess made before he answered.

Claude Code 2.1.345, released December 10, 2026, changed what happens at that point. After Claude asks the user a question, the other actions that it had planned in the same reply no longer run. Claude decides again with the answer in hand. If the postdoc replies "keep them," the next steps are chosen with that reply known, and the earlier planned actions are not carried out automatically. Running `claude --version` shows whether he has 2.1.345 or later.